N26 is a fully licensed bank that serves diverse, digital-native customers across 24 European markets. Its banking experience is 100% digital and is powered by digital, data and AI technologies. Anthropic has published a customer story about N26, which describes how the bank has used Claude, Anthropic's AI model, to automate work in customer service, chargeback handling, claim letters and financial crime analysis.